**Does the Compliance API log when someone makes a new admin key, and what it's allowed to do?**

It does. The Compliance API activity feed, `GET /v1/compliance/activities`, records an `admin_api_key_created` activity when an admin API key is created. Its `admin_api_key_id` field holds the tagged ID of the new key, and an optional `scopes` array lists the scopes granted to that key as strings.

Legacy non-scoped admin keys are the exception to watch for: their `scopes` array is empty. To list only creation events, filter the feed by type:

```
GET /v1/compliance/activities?activity_types[]=admin_api_key_created
```